A graduate student, Farid, built a survey tool for his lab in two pieces: a Python service in a `backend` folder and a user interface in a `frontend` folder. Testing means both must be up, and he is tired of juggling terminal windows.

The helper `scripts/with_server.py`, part of the webapp-testing skill in Anthropic's anthropics/skills repository, manages server lifecycle and supports multiple servers. The method is to repeat the `--server` and `--port` pair once per server, then add `--` and the command to run. The skill's backend-plus-frontend example is:

```bash
python scripts/with_server.py \
  --server "cd backend && python server.py" --port 3000 \
  --server "cd frontend && npm run dev" --port 5173 \
  -- python your_automation.py
```

Here the backend is on port 3000 and the frontend on port 5173, while `your_automation.py` holds only the Playwright steps. The skill advises running the helper with `--help` before using it.